**`thread_continue_in_flight` and `thread_already_continued` on a retry**

`thread_continue_in_flight` and `thread_already_continued` are errors that the Claude API can return when you resend a continue request on a message thread (beta). Resending is the correct first step after the stream of a continue request breaks before the `message_stop` event. The API can turn the retry down because the connection may have been lost while the server was still generating, or after it had saved the response. On either error, send your exact copy of the full conversation in a new create request, which is safe to do.